Effort is the main control for Claude Opus 5, according to Anthropic's notes for developers. It is set to one of a series of levels that Anthropic calls a ladder, and Opus 5 supports the full ladder. From the lowest level to the highest, the five values are:

```
low
medium
high
xhigh
max
```